**My plan for our repeated full-conversation cache writes on Claude: log payloads, diff them, then try cache diagnostics. Anything to check ahead of that? We run with thinking enabled.**

Check the model and the turn shape first. If thinking is enabled on a model that strips prior-turn thinking blocks, the prompt cache is invalidated server-side. Neither a payload diff nor cache diagnostics, the Claude API's opt-in server-side comparison of two requests, can localize that cause, so your plan would turn up nothing while `cache_creation_input_tokens` stays near the full conversation size.

Turn shape is the other case that both methods miss: one turn appending more than 20 positions pushes the previous entry out of the lookback window. Once you have excluded both, diffing is the right way to find a prefix being rewritten upstream of the breakpoint.